A solo developer wants her Claude-based assistant on Amazon Bedrock to tell a bakery's customers what is left in the display case right now. She understands the idea, but she has an empty file and no sense of what to write first.

She needs tool use, the feature that lets Claude access outside information. The Claude Academy course on Claude with Amazon Bedrock lists what developers often do in practice:

- Write the tool function first, which here is the code that fetches the bakery's current stock.
- Create a JSON schema specification.
- Handle the ToolUse and ToolResult parts, which correspond to Claude's request for data and the data that her server sends back.
- Include the schema with the request.

This build order differs from the execution order, which is JSON schema, ToolUse part, tool function, ToolResult part.